**Could a teammate loosen the guest policy in a group DM, or switch Claude off for a whole workspace, while Claude Tag read-only mode is active?**

Neither change goes through. While the mode is on, claude.ai and Slack refuse manual changes to `guest_policy` (the guest policy) and to `enabled` (whether Claude is on), and these two settings have no exceptions.

The refusal holds in all four places that the setting rules cover: channels, group direct messages, workspaces, and the Slack defaults, meaning Claude Tag's **Slack** page in claude.ai. Organization owners are refused as well. Read-only mode is tied to the Claude Tag API, which is in beta and limited to Claude Enterprise organizations.